The dice panel that Hana built for her tabletop group never gets past "Waiting for a roll…". Its script imports a client library from unpkg.com, and that import is being blocked.

Her panel is an MCP App, HTML that an MCP server provides and the host renders in a sandboxed frame. By default that frame runs only scripts that are inline or come from its own origin, so the `App` import from unpkg.com is refused. The fix is to list the origin under `csp.resourceDomains` on the content entry that her JavaScript `registerAppResource` callback returns:

```js
contents: [{
  uri: DICE_UI,
  mimeType: RESOURCE_MIME_TYPE,
  text: DICE_HTML,
  _meta: { ui: { csp: { resourceDomains: ['https://unpkg.com'] } } },
}]
```

Here `DICE_UI` is her `ui://` URI and `DICE_HTML` is her markup. For production, she should serve the client script from her own origin or bundle it into the HTML, and list only that origin in `resourceDomains`.